Browsers will share audio only when the user has interacted with the page. That restriction affects any web app that wants viewers to hear system or tab sound during a screen share. In the Zoom Video SDK for Web, the consequence is that share audio needs a user gesture, a point that the Zoom plugin in Anthropic's knowledge-work-plugins repository lists among its key points. The audio is requested through `startShareScreen`, and `getShareAudioStatus()` reports its status.

```javascript
await stream.startShareScreen(canvas, { audio: true });

const audioStatus = stream.getShareAudioStatus();
```